**What is `evaluated_permission` doing on `agent.custom_tool_use` events? I assumed that any custom tool call reaching my Managed Agents client was already cleared to run.**

That assumption is unsafe. A loop following dynamic workflow runs in Managed Agents (beta) runs and answers a custom tool call only when the field is `"allow"`.

Python: `case "agent.custom_tool_use" if event.evaluated_permission == "allow":`

TypeScript: `if (event.evaluated_permission !== "allow") break;`

A value of `ask` means the call has paused for confirmation, which happens under `always_ask`, or under `auto` with no determination. The guard above skips such calls, and they wait indefinitely until a separate branch answers them. That branch should cover `agent.tool_use`, `agent.mcp_tool_use` and `agent.custom_tool_use`, and deny when unattended. It must never allow every call, which would turn `always_ask` into always allow.